Ravi, a backend developer, already knows his check word for word and prefers typing it into a file to being interviewed about it. He needs to know where the file goes and what it must look like.

A Claude Code skill can be hand-written by dropping a markdown file in `.claude/skills/` inside the project. Delba de Oliveira's July 22, 2026 article uses the path `.claude/skills/verify-log-hygiene/SKILL.md`. The simplest possible verification skill is a few lines of frontmatter, the block between the `---` lines, plus a body of instructions. The article's example has `name`, `description` and `allowed-tools`, and it begins:

```
---
name: verify-log-hygiene
description: Check that error logs include the request ID and never
  include the request body. Use when the diff touches error handling
  or logging.
allowed-tools: [Read, Edit, Grep]
---
Read the error-handling paths in the current diff.
```

Ravi fills in his own values and writes his steps below the frontmatter.